The admin role in a Claude Console organization is what a person must hold to sign in to the Claude Platform `ant` CLI with the `org:admin` scope. The latest version of the CLI is required as well. With both in place, the login is an admin sign-in, and it differs in reach from a usual one: a usual sign-in works in a single workspace, while the admin sign-in is able to make changes throughout the organization.